**Reference Sheet: The 24 Tools of the Sanity Connector for Claude**

The Sanity connector in the Claude marketplace lists 24 tools, the named operations that the connector offers. They cover documents, schemas, projects, datasets, rules and documentation. This sheet sorts them into five groups by name.

**Document creation and editing (4 tools).** Both creating and patching come in a JSON variant and a Markdown variant:
- `create_documents_from_json`
- `create_documents_from_markdown`
- `patch_document_from_json`
- `patch_document_from_markdown`

**Other document tools (5 tools).** These names refer to retrieving, querying, publishing, discarding drafts and creating versions:
- `get_document`
- `query_documents`
- `publish_documents`
- `discard_drafts`
- `create_version`

**Schemas (3 tools).** One tool is named for deploying, one for getting and one for listing:
- `deploy_schema`
- `get_schema`
- `list_workspace_schemas`

**Projects, datasets and configuration (8 tools).** This is the largest group:
- `create_project`
- `list_projects`
- `get_project_studios`
- `list_organizations`
- `create_dataset`
- `list_datasets`
- `list_embeddings_indices`
- `add_cors_origin`

**Rules and guidance (4 tools).** Two names mention Sanity rules, one a migration guide and one the docs:
- `get_sanity_rules`
- `list_sanity_rules`
- `migration_guide`
- `read_docs`

The five groups account for the whole list, since 4 + 5 + 3 + 8 + 4 equals 24. Taken together, the two document groups hold nine tools, one more than the project, dataset and configuration group.